Knowing what an optimization loop may edit, and what it must leave alone, matters before the first round runs. When a Claude-powered app is improved iteratively against a fixed eval (eval hill-climbing), the files and knobs in play are listed under "will change" and the protected ones under "won't touch." That two-column layout, readable at a glance, is called the scope table, and it is signed off as part of the plan ahead of any edits.